**Q: Claude wrote a plan in VS Code and I disagree with step three. Do I have to retype the whole request?**

No. In the Claude Code VS Code extension, the finished plan opens in the editor as a Markdown document, and you can add inline comments to it. Put a comment on the part you want changed, then go to the approval prompt in the chat panel. From there you either send your feedback or accept the plan. All of this happens before Claude starts making changes.

If you've closed the plan document and need it again, type this in the prompt box while you're still in plan mode:

```text
/plan
```

That reopens the plan.